**Does a new question from the user cancel the job in progress?**

*Beginner here. Claude started a long data export through an async tool, said it was underway, and ended its turn. Then my user asked something unrelated. Have I lost the export?*

You haven't. On the Claude Messages API, a new user message doesn't end a running async tool call, which is a call whose latest `tool_result` has `status: "running"`. Since Claude ended its turn and the export has no result yet, send the user's message as usual. The call stays running.

When the export finishes, send its outcome as a late result: another `tool_result` block carrying the original `tool_use_id`. Keep the call and all its results in `messages` while it runs, and keep the tool's definition in every later request.